**Which verb adds or reads a memory in Go and C#?**

Go and C# share a prefix for working with memories in a Claude Managed Agents memory store (beta), yet two of their verbs differ. Adding a memory is `client.Beta.MemoryStores.Memories.New()` in Go and `client.Beta.MemoryStores.Memories.Create()` in C#. Reading one is `Get()` in Go and `Retrieve()` in C#. Changing one is `Update()` in both. Python and Ruby use snake case, with `create()`, `update()` and `retrieve()` on `client.beta.memory_stores.memories`. TypeScript has those same three lowercase verbs on the camel-case path `client.beta.memoryStores.memories`.